**Restricting the Claude desktop app's built-in browser**

An organization can limit the built-in browser of the Claude desktop app in chat and in Cowork, including full VM sandbox and remote Cowork sessions, where Claude Code itself has no device policy to read, as well as local ones. This works because the desktop app doesn't depend on Claude Code for these values. It looks them up directly in the admin console, the device's MDM policy, or the device's managed settings file. The keys to set are `browserExternalPageTools` or `disableBrowserExternalNavigation`.